A résumé-feedback startup tested fast mode, which gives faster output at a higher cost, along with several changes that add no spend. The founder's draft update shows only the quickest configuration, and that hides what the other changes did.

Whenever a latency lever that costs money has been measured on the Claude API, two results lead the report side by side. One is the best configuration at no more than today's cost, which shows what the changes give with no money added. The other is the best within the founder's cost limit. The gap between them is what the extra dollars buy. If one configuration wins both columns, the report says so, and if a target wait was set, it says whether each result meets it. One option is recommended, with what would change the choice, and the founder decides.